A two-person startup has an interface design it likes and now needs a working, published app. The founders ask which building platforms can take the design from here.

Four partners have described app-building connections to Claude Design, each in its own words. Replit said its Claude Design MCP integration lets builders design on-brand apps in Claude Design and then build, refine, and ship them in Replit. Lovable said people can bring their ideas to life inside Lovable as production-ready applications. Vercel said designers and developers can take a concept to a polished, on-brand interface, "then push it straight to Vercel to ship." Wix said Claude Design connects to Wix Headless, giving designers a straight path to Wix's backend infrastructure.

All four appear on Anthropic's list of Claude Design connectors, which send work to other apps, so the founders can pick the platform they already use.